Over dinner, a retired teacher is asked by his daughter whether the things he types into Claude are kept around and whether they help teach future versions of the AI. He is on the Free plan and realizes he has only been guessing.

Anthropic addresses both questions in the Consumers collection of the Anthropic Privacy Center (privacy.claude.com), which covers the Claude Free, Pro and Max plans. Three articles match what his daughter asked. For data retention, meaning how long information is kept, he should read "How long do you store my data?" For model training, there are two separate articles: "How Do You Use Personal Data in Model Training?" deals with how personal data is used, and "Is my data used for model training?" takes up whether a user's own data is used.